`ant apply` treats a version-controlled file as the definition of a Claude Managed Agents (beta) agent. Running the CLI command syncs the file and records the agent's ID in `claude-lock.json`. To change the agent later, edit the file and run the command again:

```
ant apply
```

Avoid updating such an agent outside its files, for example with a direct `POST /v1/agents/{id}`. After an outside update, the next `ant apply` refuses to run.